**`oauth.authFlow` set to `broker`**

Setting `oauth.authFlow` to `broker` on a Claude Desktop managed MCP server entry makes sign-in go through the OS identity broker for Microsoft Entra ID. The entry needs `tenantId`, `clientId` and `scope` as well. The redirect URI (by default `http://127.0.0.1:53280/callback`) has to stay registered on the OAuth client, since a device that has no broker falls back to signing in through the browser. The setting supports commercial tenants and Microsoft 365 GCC tenants only. It doesn't work with a GCC High or DoD tenant.